Forty-five minutes is how long Claude Cowork took to deliver a performance review skill for Jamf, work that otherwise would have called for a team of engineers building a custom React app. The result was also said to be more adaptive than anything Jamf would have made itself. Both claims come from Jamf's Director of AI Initiatives, Matt Benyo.